**Q: I'm writing a strict enum for `organization_installation_preference` in the Claude Enterprise Plugins API. Four values and done?**

There are four named values for this organization-wide installation setting: `required`, `auto_install`, `available` and `not_available`. A strict enum would still miss two cases.

First, a value that the Plugins API does not yet name is returned as stored, so your parser can receive a string outside those four. Give it a fallback branch that keeps the raw value.

Second, the field is null for a member-owned Plugin, one that lives in a member's personal plugin marketplace. Such a Plugin has shares instead of an organization-wide installation setting. Model the field as a nullable string with four known values.